A field sales representative comes home from a three-day trip dreading the evening she will spend labeling each charge and matching it to a meeting. Brex built its conversational expense submission, a capability powered by Claude, for that chore. As described in Anthropic's case study on Brex, the system analyzes contextual information such as calendar events, location data and spending patterns. It uses that context to categorize expenses and apply compliance rules automatically, without requiring manual input. The study says this new spender experience makes expense management nearly invisible to employees, turning it into a background process that increases compliance while eliminating administrative work. For the representative, the categorizing is done from context that the system analyzes, not from fields she fills in.